**Intercepting tools before they run in Claude Code**

A mod author who wants to inspect every tool use in Claude Code, whether it comes from the main conversation, from a subagent, or targets a tool on an MCP server, needs a hook that runs just before the tool does. Hooks are functions that Claude Code runs when a named event happens. From that position the hook has three choices: block the call, alter its arguments, or pass it on. The event that provides this position is `tool.call`, and a mod registers for it with the `on(eventName, handler)` function.